The Hubs group of the Zoom Events API has five endpoints in the granular OAuth scopes reference of the partner-built Zoom plugin, part of Anthropic's knowledge-work-plugins GitHub repository. Three of them read data and two change who hosts a hub. Each scope below is also listed with an `:admin` suffix.

| Endpoint | Scope |
|---|---|
| List hubs | `zoom_events:read:list_hubs` |
| List hub hosts | `zoom_events:read:list_hub_hosts` |
| List hub videos | `zoom_events:read:list_hub_videos` |
| Create a new hub host | `zoom_events:write:hub_host` |
| Remove hub host | `zoom_events:delete:hub_host` |